A Python MCP (Model Context Protocol) server that is set up as a `uv` project has its own dependencies, and it should run with them when a client starts it. In `uv run client.py uv --directory ./weather run weather.py`, the first `uv` runs the Python MCP tutorial client, while the second starts `weather.py` from the server's project folder. The general form of that second part, the server command, is `uv --directory <folder> run <file>`.